A credential that is set outside Java code belongs in an environment variable and not in a `-D` flag, because other users of the same computer might be able to read the command line. The Anthropic Java SDK picks such variables up through `fromEnv()`:

```java
AnthropicClient client = AnthropicOkHttpClient.builder()
    .fromEnv()
    .build();
```

For a Claude API key, the variable to set is `ANTHROPIC_API_KEY`. An auth token goes in `ANTHROPIC_AUTH_TOKEN`. The third variable, which carries the base URL and not a credential, is `ANTHROPIC_BASE_URL`.